**Reference: The Tools of the Zapier Connector for Claude**

The Claude marketplace listing for the Zapier connector names 24 tools. Grouped by the words in their names, they fall into five families.

**Actions (5 tools)**
- `discover_zapier_actions`
- `inspect_zapier_actions`
- `enable_zapier_action`
- `execute_zapier_read_action`
- `execute_zapier_write_action`

**Workflows (8 tools)**
- `create_workflow`, `get_workflow`, `list_workflows`, `update_workflow`
- `enable_workflow`, `disable_workflow`, `run_workflow`
- `import_zap_to_workflow`, whose name includes Zap, Zapier's term for an automation

**Workflow drafts (4 tools)**
- `create_workflow_draft`
- `update_workflow_draft`
- `run_workflow_draft`
- `publish_workflow_draft`

**Triggers (4 tools)**
- `search_triggers`
- `get_trigger_fields`
- `get_trigger_field_choices`
- `get_trigger_run`

**Runs (3 tools)**
- `list_workflow_runs`
- `check_workflow_run`
- `get_run_output`

Two naming details are easy to miss. The discover and inspect tools end in the plural `actions`, while the enable and execute tools end in the singular `action`. Workflow tools use `enable` and `disable` as a pair, and the verb `publish` appears only in a draft tool.

The listing also describes, in ordinary language, what a user can manage from a Claude chat. Automations can be listed, checked, paused, edited or deleted. A user can see which apps are connected, sign in to new ones, and choose which actions are enabled. A task that comes up repeatedly can be saved as a Zapier skill.